Daniel's script reports exactly 20 people in the engineering access group, though he knows roughly 300 engineers were added. Nothing failed; the list is simply short.

The number comes from a default. The Claude API's List RBAC Group Members endpoint (a beta organization endpoint, available to Claude Enterprise organizations only) returns results in pages, and the optional `limit` query parameter sets how many items a page holds. Left out, `limit` is 20. It accepts any value from 1 to 1000. To fit his RBAC (role-based access control) group on one page, Daniel raises it:

```bash
curl "https://api.anthropic.com/v1/organizations/rbac_groups/$RBAC_GROUP_ID/members?limit=500" \
    -H 'anthropic-version: 2026-10-21' \
    -H "Authorization: Bearer $ANTHROPIC_API_KEY"
```

A group with more than 1000 members cannot fit on a single page, because 1000 is the maximum. In that case he would fetch further pages by passing the response's `next_page` token as `page`.